**A 400 after guessing a filter name**

Tomás, a junior developer at a consultancy, tried to look up one colleague's Claude artifacts by adding `filter[]=email:...` to his request. The server answered with a 400.

On the Claude API's Get Artifact Activity endpoint, `GET /v1/organizations/analytics/artifacts`, an unsupported filter dimension returns 400. Five dimensions are supported in `filter[]`:

- `artifact_type`: a canonical MIME type such as `text/markdown`, or `other`
- `is_shared`: `true` or `false`
- `product`: a surface that creates artifacts
- `rbac_group_id`: a role-based access control (RBAC) group
- `user_id`: a tagged `user_...` id, as emitted in responses

Tomás needs `user_id` with the colleague's tagged id. Such ids appear in response rows when a request groups by `user_id`.

```bash
curl -G https://api.anthropic.com/v1/organizations/analytics/artifacts \
    -H 'anthropic-version: 2026-10-21' \
    -H "Authorization: Bearer $ANTHROPIC_API_KEY" \
    -d 'date=2026-09-01' \
    -d "filter[]=user_id:$USER_ID"
```